Tools from the MCP C# SDK (`ModelContextProtocol`) can be used directly with an `AnthropicClient`, and a shared abstraction is the reason. The Anthropic C# SDK implements an interface from `Microsoft.Extensions.AI.Abstractions`, which opens the Claude API client to other libraries that integrate with the same core abstractions. `Anthropic.Services.IBetaService` can be used this way too. The interface that makes the connection is `IChatClient`.